**What changes when you pick a different bucket region**

Object location changes with the region of a customer-owned Google Cloud Storage bucket in Enterprise Frontier Safeguards (beta), and your network transfer costs can change too. The location of model inference stays the same, and so does the place where Anthropic processes your data. Valid choices appear in the **Connect storage** dialog of the Claude Console, under **Google Cloud region**. Costs can vary because Anthropic accesses the bucket from one region, the one it recommends: `us-east5`.